Ordinary Claude Tag Bundles, meaning any Bundle other than the on-call Bundle and a channel's own Bundle, have their attachments locked by Claude Tag read-only mode in three places: channels, group direct messages, and workspaces. Attaching or detaching one there by hand is refused, and so is deleting it while it is attached to any of them. Attaching or detaching it anywhere else, such as on the Slack defaults (Claude Tag's **Slack** page in claude.ai), is allowed. The Claude Tag API is in beta for Claude Enterprise organizations only.